The legacy `.exe` install of Claude Desktop on Windows leaves out the virtual machine that Claude uses for tasks. Before Claude Desktop 20.10192.0, a device with that install can't run tasks. In 20.10192.0 or later tasks run, but Claude can't run shell commands or create Word, Excel, PowerPoint or PDF files, and it writes Markdown, HTML or CSV instead. In a Claude Desktop on third-party (3P) deployment, move such devices to the `.msix` package so Claude can run shell commands.